**Pipeline selection in the nextflow-development skill**

Step 2 of `nextflow-development`, a skill in Anthropic's Bio-Research plugin, matches each kind of sequencing data to an nf-core pipeline at a pinned version. RNA-seq goes to `rnaseq` 3.22.2 for gene expression, WGS/WES to `sarek` 3.7.1 for variant calling, and ATAC-seq to `atacseq` 2.1.2 for chromatin accessibility. A script can auto-detect the data type:

```bash
python scripts/detect_data_type.py /path/to/data
```

The skill marks this step as a decision point and tells Claude to confirm the pipeline with the user before proceeding.